**Q: After scVI finishes training, I still build my neighbor graph on PCA as usual, don't I?**

No. In the scRNA-seq integration reference from the scvi-tools skill of Anthropic's bio-research plugin, the neighbor graph is built on scVI's integrated latent representation. That representation comes from `get_latent_representation()` and is stored in `adata.obsm["X_scVI"]`, and `use_rep="X_scVI"` points the neighbor step at it:

```python
adata.obsm["X_scVI"] = model.get_latent_representation()

sc.pp.neighbors(adata, use_rep="X_scVI", n_neighbors=15)
sc.tl.umap(adata)
sc.tl.leiden(adata, resolution=1.0)

sc.pl.umap(adata, color=["batch", "leiden"], ncols=2)
```

The example uses 15 neighbors, computes a UMAP embedding for visualization, and runs Leiden clustering at resolution 1.0. The final plot colors the UMAP by batch and by Leiden cluster to visualize the integration. Here `sc` is scanpy and `model` is the trained scVI model.